**Why the plugin creation options are missing from the Add menu**

*My colleague at another company has "Create with Claude" under Add on the plugins page. My menu has neither that nor "Create a plugin". I assume I'm just looking in the wrong place?*

If you've opened **Add** on the your plugins page and see neither **Create with Claude** nor **Create a plugin**, you're in the right place, and plugin creation isn't available on your account. Two things can switch it off. Your organization can turn plugin creation off through an organization setting, and your IT department can turn it off through its configuration of the Claude desktop app. Those are the two places to ask about if you need to create plugins.